To know which categories to review, where materiality is set and how findings should be stated, Claude is directed to `~/.claude/plugins/config/claude-for-legal/corporate-legal/CLAUDE.md`. Thresholds specific to one deal, along with where its virtual data room (VDR) is located, come from `deals/[code]/deal-context.md` under that same directory. When the deal file is missing, the instruction is to ask the user which deal this is for. These loading rules come from diligence-issue-extraction, a skill of the corporate-legal plugin in Anthropic's claude-for-legal repository.